**Claude requested several tools in one response. I've been planning to add a separate user message per result and call the API after each. Is that the usual pattern?**

The Claude Cookbook's traditional tool calling loop does it differently. It runs every tool requested in the response, gathers the `tool_result` blocks in a list, and appends that list once as a single user message. The next Claude API call happens only after that. In Python with the Anthropic SDK, where `tool_functions` maps tool names to functions:

```python
tool_results = []
for block in response.content:
    if isinstance(block, (BetaToolUseBlock, ToolUseBlock)):
        result = tool_functions[block.name](**block.input)
        tool_results.append({
            "type": "tool_result",
            "tool_use_id": block.id,
            "content": str(result),
        })
messages.append({"role": "user", "content": tool_results})
```

The assistant's own response is appended to `messages` before this step.